Federated identity is off the table this month for a community orchestra's volunteer sysadmin, who has no time to learn it. He still wants Claude to read rehearsal schedules from an MCP server on a small Kubernetes cluster, and he hopes the installer will create everything else.

MCP tunnels on Claude Platform (research preview; access must be requested) support this through the Anthropic Helm chart's manual path, which skips programmatic access. One convenience disappears: the setup hook creates a tunnel only with programmatic access. Manual provisioning always begins with a tunnel created in the Claude Console.

From that tunnel he records its ID (`tnl_...`), its tunnel token and its tunnel domain. Besides `helm` and `kubectl`, this path uses `openssl` 1.1.1 or later. He also generates the certificate authority (CA) and server certificate himself, registers the CA in the Console and supplies the credentials as Secrets.